A Claude Code cloud session launched from the terminal gets its code by cloning the GitHub remote of your current directory at your current branch. Your local checkout isn't copied. When the Claude GitHub App is installed on the repository, commits you haven't pushed are absent from the cloud VM, and so are uncommitted changes. Run `git status` and push first, then use `claude --cloud` followed by a task description. One exception exists: if the repository has no git remote, or the Claude GitHub App isn't installed on it, Claude Code uploads your local repository instead.